**`MCP_SANDBOX_PORT` and the loopback-only web Inspector launch**

`MCP_SANDBOX_PORT` pins the separate sandbox port from which the web MCP Inspector serves the UI of an MCP App (a tool carrying a UI widget). Setting it keeps the address explicit for automation, which needs to know where that UI is. For automated review, launch the web Inspector once, on loopback only:

```bash
TOKEN="$(openssl rand -hex 24)"
HOST=127.0.0.1 CLIENT_PORT=6274 MCP_SANDBOX_PORT=6275 \
MCP_AUTO_OPEN_ENABLED=false MCP_INSPECTOR_API_TOKEN="$TOKEN" \
mcp-inspector --web &
```